**Q: What join settings does a Zoom video bot on Windows use? I can't tell whether video should be switched on if I'm faking the camera.**

Video has to be on. The video bot example in the Zoom plugin's Windows Meeting SDK guide sets `isVideoOff = false`, since the virtual camera (a custom video source replacing the real one) needs video enabled. That example turns audio off with `isAudioOff = true`. It joins with the user type `SDK_UT_WITHOUT_LOGIN` and fills in a `JoinParam4WithoutLogin` with the meeting number, password and display name.

```cpp
JoinParam joinParam;
joinParam.userType = SDK_UT_WITHOUT_LOGIN;

JoinParam4WithoutLogin& params = joinParam.param.withoutloginuserJoin;
params.meetingNumber = 1234567890;
params.psw = L"password";
params.userName = L"Video Bot";
params.isVideoOff = false;
params.isAudioOff = true;
```